The Claude Academy course on building an MCP server teaches three skills. By the end, you know how to write MCP tools, how to test those tools, and how to host your MCP server so that other people can use it. MCP is the Model Context Protocol, an open-source standard, and an MCP server connects Claude to an API.